Named subagents continue to exist in Claude Code after the experimental agent teams feature is turned off with `CLAUDE_CODE_EXPERIMENTAL_AGENT_TEAMS` set to `0`. Claude may still give a subagent a name, and that name keeps working as a `SendMessage` address for messaging between agents. Claude receives each subagent's result when it completes. A subagent works within a single session, unlike the independent teammates of an agent team.